Someone mistypes a value in the spreadsheet that a construction firm uses to add Claude to each job site's Slack channel. The provisioning tool gets a `400`, and its author needs to know what state the channel was left in.

The Claude Tag API (beta, available only to Claude Enterprise organizations) reports this as `slack_channel_set_up_settings_refused` in `error.details.error_code`. The message follows this pattern, where braces mark the parts that vary:

```text
settings.{setting}: {reason}
```

The API refused that setting while setting the channel up. The channel remains set up, but with nothing stored, so the other values in the request weren't saved either. The author fixes the setting named in the message and then picks one of two routes: change the channel's settings, using the ID in `error.details.slack_channel_id`, or send the setup request again.